Pull delivery is how the Compliance API serves session transcripts to Claude Enterprise organizations. A client queries and exports them over HTTPS from Anthropic-hosted infrastructure, and both endpoint families, local (sessions on users' machines) and remote (sessions in the cloud), accept the Compliance Access Key the organization already holds. The OpenTelemetry alternative, offered for Cowork and Claude Code, runs the other way. It streams data by push to an OTLP collector, leaves the collector and storage for you to run, and depends on an admin configuring an OTLP endpoint and content-capture settings.